Claude Cowork is available to all Claude users, according to Anthropic's article "How people are using Claude Cowork." The product extends the agentic capabilities of Claude Code to Claude's chat interface. For people who want to get started with it, Anthropic offers a course titled "Introduction to Claude Cowork."